If Claude Desktop on 3P refuses a Vertex Workforce Identity sign-in callback on account of its referrer, check the app log, which records the host that was rejected. The host of the authorization URL is accepted already; other hosts have to be listed. Add the logged hostname, separated from any others by spaces, to `additionalRedirectReferrerHosts` in the `inferenceVertexWorkforceOidc` object.